A landscaper reads a draft email to a prospect, spots a phrase he would never say, and tells Claude to cut it. He wants to know the phrase will not turn up again in next week's batch.

In Anthropic's small-business plugin, the outreach-composer skill tells Claude that applying the edit to this one draft and moving on is the wrong response. Claude is meant to do three things: apply the edit, write it into the shared voice profile (the record Claude reads so that drafts sound like the owner), and say so. The skill's example reply is:

```
Cut it, and noted it in your voice profile so it won't come back.
```

The reason given is that an owner who has to make the same correction in every batch concludes the skill is not learning and returns to writing by hand.